On a Friday afternoon, a hobbyist who runs a recipe database on his home machine wants the quickest way to check whether Claude can reach it from outside. He has Docker installed and does not want to work through a setup guide by hand.

Anthropic's mcp-tunnels plugin gives him one command, `/create-docker-mcp-tunnel [deployment-dir]`. It drives the MCP tunnels quickstart end to end on his own machine, using Docker Compose with credentials that he supplies manually. The plugin's README calls this the shortest path for local testing. The command walks him through the parts that only he can do in the Claude Console and runs everything else.

The deployment directory argument is optional, so either form works:

```
/create-docker-mcp-tunnel
/create-docker-mcp-tunnel ~/work/my-tunnel
```

The second form names `~/work/my-tunnel` as the deployment directory.